`wolfram_alpha_query`, the Python helper in the Claude Cookbook Wolfram Alpha recipe (April 3, 2024), has two return paths that depend on the HTTP status of the Wolfram Alpha LLM API reply. Status 200 yields the response body, `response.text`. Any other status yields a string with the status code and body; the function does not raise an exception for it. Whichever string results is handed to Claude as the tool result.

```python
if response.status_code == 200:
    return response.text
else:
    return f"Error: {response.status_code}: {response.text}"
```